Signing in to the Claude Console through Google Cloud or AWS changes how you get to Anthropic's Verification Portal. Skip the sign-in at portal.anthropic.com, go to the Console's Grants or Programs page (https://platform.claude.com/settings/grants), and click **Open Verification Portal**. If your company doesn't have an Anthropic organization at all, the portal lets you create an account for free, and the choice to make there is **Company or organization**.